Dev wants to try a new accessibility checklist, so he puts it in the same pull request as a redesigned signup form and expects the automated review to judge the form against it. The review never mentions the checklist.

Claude Code's Code Review takes its instructions from the root `REVIEW.md`, which can include a file beside it through a line like this:

```markdown
@review-accessibility.md
```

The review reads `REVIEW.md` and its included files from the same commit, and never from the pull request's own changes. A checklist that exists only in Dev's pull request is out of reach.

He opens a separate pull request with `review-accessibility.md` and the `@` line, then merges it into the branch that `REVIEW.md` is read from. The recommended setup is a protected default branch, since includes need a protected branch. Later reviews apply the checklist.